**Q: In the Zoom plugin's `ZoomAuth` example: what base URL, what headers, which env vars?**

`ZoomAuth` is the Node.js class for Server-to-Server OAuth in the Zoom plugin's Authentication Guide (Anthropic's `knowledge-work-plugins` repository). Its `apiRequest` method appends the endpoint to `https://api.zoom.us/v2` and sends a bearer token with a JSON content type:

```javascript
const config = {
  method,
  url: `https://api.zoom.us/v2${endpoint}`,
  headers: {
    'Authorization': `Bearer ${token}`,
    'Content-Type': 'application/json'
  }
};
```

Credentials come from three environment variables:

```javascript
const zoom = new ZoomAuth(
  process.env.ZOOM_ACCOUNT_ID,
  process.env.ZOOM_CLIENT_ID,
  process.env.ZOOM_CLIENT_SECRET
);

const users = await zoom.apiRequest('GET', '/users');
```

That last call sends a GET to `https://api.zoom.us/v2/users`.